**Q: Where's the full rebalancing analysis in the `/pre-meeting` doc?**

It lives in a different skill. Within Anthropic's Claude for Financial Advisors plugin, `/pre-meeting` keeps its Portfolio Review section at the level of a meeting summary: performance against the benchmark, top contributors and detractors, holdings, an allocation drift table, cash and flows, and gains. Instead of deepening that section inline, the skill closes it with one line offering to run `/portfolio-rebalance-review`. That second skill is the one offered for a full drift analysis, rebalancing options, tax-aware trades and a rationale memo.